Between one tool result and the next tool call, Claude Opus 5.5 may reason about the problem, write a brief note for the user, or do both in the same response. Setting `thinking.display` to `"updates"` (beta, Messages API) fills in the notes while the reasoning blocks stay empty. The audience tells the two apart: text addressed to whoever is watching the agent is a progress update, and reasoning between the calls is interleaved thinking.